`par`, in the Python below, is the dictionary that a Sign in with Claude (beta) back end builds on each click of the sign-in button and stores in the user's session. It follows the POST to `/v1/oauth/par` on `auth.claude.com`, known as a pushed authorization request, whose `httpx` result is `response`:

```python
response.raise_for_status()  # on an error, do not redirect the browser

par = {
    "state": state,
    "nonce": nonce,
    "code_verifier": code_verifier,
    "request_uri": response.json()["request_uri"],
}
```

Every click triggers a new push with new values. The redirect follows only when the call succeeded; an error status raises first, and the browser isn't redirected.